Marisol writes content for a language-learning startup and does not write code. A colleague created the company's Claude Console organization and pointed her to Workbench. She figured that paying could wait until the engineers began calling Claude from their software, since she was not touching the API herself.

That plan does not work, because Workbench has the same requirement as the Claude API: the organization's balance must hold usage credits before either one can be used. Usage credits are prepaid, meaning they are bought ahead of use. To unblock Marisol, the startup needs to fill out additional information about the organization and its use case, enter payment details, and fund the account. The same step also prepares the engineers, who can use the Claude API in a commercial application once credits are purchased.